**How to fetch one Claude Tag Bundle credential with curl**

A Bundle credential is a secret that a Claude Tag Bundle holds for an outside service. These steps read one credential's record through Get Bundle Credential, an endpoint of the Claude API's beta Claude Tag organization API.

1. Collect the two identifiers that go in the URL path. Both are strings. Set `BUNDLE_ID` to the value for the `bundle_id` parameter, which starts with `capp_`. Set `CREDENTIAL_ID` to the value for the `credential_id` parameter, which starts with `apc_`.

2. Put your API key in `ANTHROPIC_API_KEY`. The call below sends it as a bearer token in the `Authorization` header.

3. Choose the version and beta headers. The endpoint lists `anthropic-version` as an optional string and `anthropic-beta` as an optional array of AnthropicBeta values. This call sends both, with the values `2026-10-21` and `experimental-claude-tag-2026-10-21`.

4. Send the request:

```bash
curl https://api.anthropic.com/v1/organizations/claude_tag/bundles/$BUNDLE_ID/credentials/$CREDENTIAL_ID \
    -H 'anthropic-version: 2026-10-21' \
    -H 'anthropic-beta: experimental-claude-tag-2026-10-21' \
    -H "Authorization: Bearer $ANTHROPIC_API_KEY"
```

5. Check the result. Success is HTTP 200 with a `BetaClaudeTagBundleCredential` object in the body. An example of that object has eleven top-level fields: `id`, `allowed_hosts`, `auth`, `bundle_id`, `created_at`, `display_name`, `last_used_at`, `path_prefixes`, `read_only`, `type` and `updated_at`. Its `type` is `"bundle_credential"`.

If you assemble the URL by hand, look at the prefixes before sending. The `capp_` identifier follows `/bundles/`, and the `apc_` identifier follows `/credentials/`.